Mechanics at a motorcycle shop ask an iPad assistant for torque specs, and the owner wants answers drawn only from manufacturer sites. The developer's workaround is a long prompt that lists acceptable sites and asks Claude to keep lookups few.

Claude for Foundation Models, the beta Swift package that offers Claude through Apple's Foundation Models framework (iOS, macOS, visionOS and watchOS 27, all in beta), has arguments for both limits. Its web server tools, `.webSearch` and `.webFetch`, run on Anthropic's infrastructure, and each accepts two optional arguments. `domains` is a filter written as either `.allowing([...])` or `.blocking([...])`. `maxUses` caps how many times the tool is used.

The shop's case calls for `.allowing([...])` with the manufacturer domains, while `.blocking([...])` suits excluding specific sites. The tools are listed in `serverTools:` on `ClaudeLanguageModel`, for example `serverTools: [.webSearch(maxUses: 5)]`.